**An agent with twelve tool turns and a 4,000-token limit**

An agent that makes twelve Claude API requests in a tool loop, each limited to 4,000 tokens, can produce far more than 4,000 tokens overall, because the limit is applied to each request separately. Within one request it is firm and counts thinking and text together. That per-request hard limit is `max_tokens`. When the goal is a target covering all twelve requests, the setting to use is a task budget.